A closed matter drops out of active rollups because `/portfolio-status` filters it, yet its row in the matter log `_log.yaml` and its folder both remain. The row keeps every field it had and is updated with five values: `status: closed`, a `closed` date in YYYY-MM-DD form, `outcome` holding the resolution type, `final_cost` as a dollar amount, and `last_updated` set to today, since the close is the last touch. The update is made by matter-close, a skill in the litigation-legal plugin of Anthropic's claude-for-legal repository.